**I set my region and workspace ID for Claude Platform on AWS, but `ant` seems to be authenticating as something else. What overrides it?**

Several credentials rank above the AWS settings in the `ant` CLI's lookup order, and the first match wins. On `ant` 1.42.0 or later, clear all of them:

- Unset `ANTHROPIC_API_KEY`, `ANTHROPIC_AUTH_TOKEN` and `ANTHROPIC_PROFILE`.
- Don't pass `--profile`.
- Set no Workload Identity Federation variables.
- Leave `ANTHROPIC_GOOGLE_CLOUD_PROJECT`, `ANTHROPIC_GOOGLE_CLOUD_WORKSPACE_ID` and `ANTHROPIC_GOOGLE_CLOUD_LOCATION` unset.

```sh
unset ANTHROPIC_API_KEY ANTHROPIC_AUTH_TOKEN ANTHROPIC_PROFILE
unset ANTHROPIC_GOOGLE_CLOUD_PROJECT ANTHROPIC_GOOGLE_CLOUD_WORKSPACE_ID ANTHROPIC_GOOGLE_CLOUD_LOCATION
ant auth status
```

The final command confirms whether AWS is now the active credential.